Several large pilots with engineering teams of every size had been closed by HumanLayer between the start of Q4 2025 and Anthropic's November 17, 2025 profile of the company. The pilots deployed tools and workflows built with Claude Code. For teams wanting many Claude agent sessions running at once, on worktrees and remote cloud workers, HumanLayer's product is CodeLayer.